**Questions and answers: the numbers behind Twilio's Feature Factory**

*Who built it, and how long did it take?*
Anthropic's customer Q&A credits Michael Carpenter, Director of Product on Twilio's Programmable Voice team and an 11-year veteran of the company. It says that he built the Feature Factory, a self-learning development system, over 51 days, working solo with Claude Code.

*What does Twilio do?*
The company offers programmable tools and APIs through which developers and businesses integrate voice, video, text messaging, email and authentication directly into their own applications.

*How fast did it build an IVR?*
Carpenter reported 5 minutes and one pass for a self-service IVR (interactive voice response application), a job that used to take multiple iterations.

*What was the 10-minute build?*
That was a full AI voice agent that takes pizza orders, including recording, transcription and SMS confirmation.

*Where does the figure of 29 bugs come from?*
A Twilio function was throwing errors because a response body was passed as an object instead of a string, which crashes the serverless runtime. Carpenter fixed that, yet alerts continued, since a second and unrelated bug produced the same error code. After both root causes were understood, he said, Claude ran a single regex across the codebase and turned up 29 more latent instances of the pattern in seconds. The Q&A does not name the Claude model version involved.

*What does 425 count?*
It is the number of API tools that the Q&A lists as packaged into the resulting Claude Code plugin, which Carpenter said holds hundreds of hours of accumulated Twilio knowledge for any developer to use.